# Briefing: Tool Declarations in Three Workflow Templates

**Subject.** Anthropic's claude-plugins-official repository contains the plugin-dev plugin, whose command-development skill has an advanced-workflows reference for Claude Code slash commands. Many of its template commands list their tools in an `allowed-tools` frontmatter field. Three patterns are covered here, with the declaration each one uses.

**Running validations in parallel.** The Parallel Execution Pattern puts a single command in charge of multiple simultaneous operations.

```markdown
---
description: Run comprehensive validation
allowed-tools: Bash(*), Read
---
```

Four jobs start at once: code quality checks, security scanning, a dependency audit and performance profiling. While they run, the command polls each process and reports progress. Once all are complete, it gives a summary and then the collated results from every check.

**Continuing a stored workflow.** A state file is a `.local.md` file that records where a workflow stands. The template that picks a workflow back up declares `allowed-tools: Read, Write` and includes the state through the file reference `@.claude/plugin-name-workflow.local.md`. Its next step is determined by parsing the YAML frontmatter of that file.

**Signalling between commands.** In Cross-Command Communication, one command leaves a marker file for others to find. The template that marks a feature complete declares `allowed-tools: Write` and creates `.claude/feature-complete.flag`. It names `/integration-test`, `/docs-generate` and `/release-notes` as commands the flag is meant for. The release-notes template has a different declaration and checks whether the marker exists:

```markdown
---
description: Generate release notes
allowed-tools: Read, Bash(git:*)
---

if [ -f .claude/feature-complete.flag ]; then
  Feature ready for release notes
fi
```